**Worked example: rolling out Anthropic Sandbox Runtime to Windows workstations**

An administrator is bringing Anthropic Sandbox Runtime (srt) to a team's Windows machines, some x64 and some arm64, alongside a few Macs.

She starts with dependencies and finds nothing extra to install on either system. The Macs need no additional software. For Windows, the npm package bundles the `srt-win.exe` helper for both architectures, although a one-time elevated `windows-install` step is required.

Next she reviews the isolation model, noting that Windows support is alpha. Sandboxed processes run as a dedicated local user, `srt-sandbox`, apart from the calling user. Outbound traffic meets a Windows Filtering Platform (WFP) egress fence keyed on that account's security identifier (SID), the process holds a write-restricted token, and explicit access control entries (ACEs) grant or deny it the configured filesystem paths.

Her fleet install runs as SYSTEM, which works because of where the password is kept. The install creates the `srt-sandbox` account, the `sandbox-runtime-users` local group and a machine-wide WFP filter set, and it stores the account's random password DPAPI-encrypted in `HKLM\SOFTWARE\sandbox-runtime`. When one user rotates the password, the copy that other users read is updated.

Nobody has to log out. Since the filters key on the sandbox account's SID, each developer's own network and services, and every other principal on the machine, carry on unaffected.

Later the team upgrades to the release that raised the recorded setup version from 2 to 3, a change made because it keeps write grants on project directories between sessions. Developers see `initialize()` and `checkDependencies()` report that the sandbox was set up by a different release, and nothing is granted or run. The administrator runs `windows-install` once more on each machine, which upgrades in place with nothing uninstalled.